**Q: I assumed a team is either "AI-native" or it isn't. We use Claude for some things and still do others by hand. Are we doing it wrong?**

No, a mixed position is the common one. Claude Academy's AI-native SDLC playbook treats the traditional software development lifecycle (SDLC) and the AI-native SDLC, supported by Claude, as two ends of a spectrum, and most organizations sit somewhere between them. The two descriptions mark the extremes for each of six stages: Plan, Design, Build, Test, Deploy and Maintain. A team might, for example, have AI generating its tests and code, which matches the AI-native end of Build, while humans still review every line before release, which matches the traditional end of Deploy.